**Am I limited to the newest Claude models in the Console agent builder, or can I use an older one like Opus 4.5?**

Older models work too, including Opus 4.5 as `claude-opus-4-5-20251101`. The Claude Console agent builder for Claude Managed Agents is in beta on every model, and it supports these model IDs:

* **Fable:** `claude-fable-5-2`, `claude-fable-5-1`, `claude-fable-5`
* **Mythos:** `claude-mythos-5-2`, `claude-mythos-5-1`, `claude-mythos-5`, `claude-mythos-preview`
* **Opus:** `claude-opus-5-6`, `claude-opus-5-5`, `claude-opus-5`, `claude-opus-4-8`, `claude-opus-4-7`, `claude-opus-4-6`, `claude-opus-4-5-20251101`
* **Sonnet:** `claude-sonnet-5-6`, `claude-sonnet-5-5`, `claude-sonnet-5`, `claude-sonnet-4-6`
* **Haiku:** `claude-haiku-5-5`, `claude-haiku-4-5-20251001`

You pick the model as part of the agent definition, together with writing the system prompt. Two IDs carry a date suffix, `claude-haiku-4-5-20251001` and `claude-opus-4-5-20251101`, and the rest don't.